Anthropic's Enterprise AI Transformation Guide argues that technical solutions alone cannot drive AI transformation. People and processes must evolve alongside the technical implementations, which makes change management part of the work. The guide warns that organizations treating change management as an afterthought often struggle with adoption.